**Habits from built-in tools that MCP tools do not share**

Someone who has tuned `web_search` or `web_fetch` in Claude Managed Agents (beta) might expect the same web settings to govern tools served over the Model Context Protocol (MCP). Those settings have no effect there. The `type` field, which entries in the built-in agent toolset take, is likewise not part of an entry for an MCP tool. The entries in question are the items of the `configs` array on an `mcp_toolset`, so built-in configuration carries over to them only in part.